**Q: My Admin API key from Claude Console gets a 403 when I list chats through the Compliance API. It's an admin key, so what am I missing?**

A scope that this key type can't hold. Content and directory endpoints of the Compliance API, such as chats and files, require scopes that only a Compliance Access Key created in claude.ai can carry. A Console Admin API key gets a 403 `permission_error` that names the scope the endpoint family requires. Listing chats returns this:

```json
{
  "error": {
    "type": "permission_error",
    "message": "Missing required scopes. Got: ['api:admin', 'read:compliance_activities'] Needed one of: ['read:compliance_user_data', 'read:org_audit']"
  }
}
```

`Got` lists what your key has, and `Needed one of` lists what would be accepted. Switch to a Compliance Access Key with `read:compliance_user_data` to list chats.